**Controlling whether Claude can act on web pages for a member**

Some Claude Enterprise members may need Claude to browse web pages and take actions on them through a browser extension, and others may not. Admins decide this for members on custom roles with the Claude in Chrome capability, which opens access to the extension called Claude in Chrome. A member gets it when any of their custom roles grants it, so restricting someone means leaving it off in all of their roles.